A judge planning an early round of a proof attempt needs different instructions from one planning a late round. The rules for concluding change at round MIN_ROUNDS, a warning about the end of the run matters only in the final two rounds, and extra summary rules begin at round ESC_ROUND. The siege skill of the math-proof plugin (`/math-proof:siege`) handles this with round-dependent placeholders in its plan brief: `{CONCLUDE_RULE}` for the first change, `{HORIZON}` for the warning, and `{ESC_SUMMARY}` for the added rules. The latter two are left blank until their rounds arrive.